Claude Cowork reports an unsourced figure in Claude Academy's year-end campaign example for nonprofits. Ahead of the appeal going out, Claude tells the operations lead that it can't find a source for one impact number, a figure describing what the organization's work achieved. This is one of two issues that Claude raises before sending, the other being the tax wording.